An agent equipped with `bash` and `web_fetch` can act on instructions in ways that have real consequences, which makes the origin of those instructions important. In Claude Managed Agents, currently in beta, one origin is the `.claude/skills` directory of a GitHub repository mounted on the session. A skill placed there by a merged outside pull request, a contributor or a compromised dependency loads at session start with no review. The risk therefore comes down to commit access: whoever can commit to the mounted repository can introduce or rewrite a repository skill, so stick to trusted repositories.